A family shares one laptop and a language-tutoring site. The father is still logged in when his daughter adds the site's connector in Claude and chooses **Continue with Claude**. The developer's server ignores existing sessions in this flow, so she signs in as herself while the browser holds his login.

Connector sign-up with Claude (signing in with Claude is in beta) permits treating a logged-in person as logged out. If they then sign in as someone else, the developer decides which account to use. The server logs the person in to that account and names it on the permission screen, the page where a person allows an OAuth client such as Claude to access their account.

One rule is fixed: don't store the `sub`, the value used to look up the account of the person signing in with Claude, on the account that the browser was already logged in to. The daughter's `sub` must not land on the father's account.